**Interrupted text under Resumable Messages: continued or rewritten?**

*My renderer appends whatever comes next to what's already on screen. With Resumable Messages turned on, if a fallback model takes over partway, can I keep appending?*

Don't count on a continuation. When Resumable Messages is turned on and server-side fallback (the Claude Messages API beta enabled with `server-side-fallback-2026-07-01`) hands a request to another model, that fallback model starts the interrupted text again from the beginning. It doesn't carry on from the first model's last word. A renderer that only appends would show the partial text followed by a fresh start of it. The `fallback` content block marks where one model handed over to the next, so your display code can use it to detect the switch.